**Q: Once an MCP server has passed our security check, it's approved for good and we can move on, correct?**

Not according to Anthropic's guide "Scaling agentic coding across your organization," which recommends quarterly reviews of all approved MCP servers. These are the Model Context Protocol integrations that add context and functionality to Claude Code. Each review should check for security updates, vulnerability reports, and changes in vendor security practices. The guide also advises maintaining an integration lifecycle that includes deprecation plans for tools that don't meet evolving security standards, so a server approved earlier can be retired later.